The on-call engineer for a pharmacy's stock-reordering assistant finds this 400 error repeated five times in the logs, once per automatic retry, after an upgrade to Claude Fable 5.2:

```text
messages.5.content.0: Invalid `signature` in `thinking` block. The block is bound to a different conversation. Remove the block, or set `thinking.block_binding.prefix_mismatch_behavior` to "drop_block". That setting requires the `thinking-binding-controls-2026-08-01` value in the `anthropic-beta` header.
```

This is a failed prefix check: the code changed `system`, `tools`, or earlier messages mid-conversation and then sent thinking blocks back. More retries won't help, because resending the same request body doesn't clear the error.

The message offers two ways out. The engineer can remove the block, or set `thinking.block_binding.prefix_mismatch_behavior` to `"drop_block"` while sending `thinking-binding-controls-2026-08-01` in the `anthropic-beta` header. Dropping is a stopgap until the edit is fixed, since it can raise output tokens.